A veterinary clinic's appointment assistant holds long chats with pet owners through the Claude API. After a release, `cache_read_input_tokens` in the response `usage` dropped to zero, which shows that prompt caching broke but not where.

The way to locate the break is to log the full JSON body of several consecutive requests and diff each adjacent pair. A difference at the end is normal, since every request appends a new turn. The overlap is what matters: request 4's prompt must reappear byte for byte as the start of request 5. Remove the `cache_control` markers before comparing, because their position moves between requests without breaking anything. Then read from the top. The first difference left inside the overlapping region is the invalidation point, because prompt caching is a prefix match and any changed byte invalidates everything after it.